# The Cobrowse SDK API Reference in the Zoom Plugin

Anthropic's knowledge-work-plugins repository on GitHub includes a partner-built Zoom plugin, a Claude plugin for planning, building and debugging Zoom integrations. Its rest-api skill keeps a reference file named `cobrowse-sdk-api.md`, titled "Zoom Cobrowse SDK API". The file describes itself as the authoritative endpoint inventory for the Cobrowse SDK, which means that it is a catalogue of the HTTP methods and paths that the API offers.

The inventory is derived from Zoom's own definition of the API. It mirrors the official Zoom API Hub OpenAPI document for the Cobrowse SDK product area, and the methods and paths in its tables are generated from the `paths` object of that document. The file names the OpenAPI JSON as its canonical source:

```
https://developers.zoom.us/api-hub/cobrowse-sdk/methods/endpoints.json
```

It also records the base URL of the API, `https://api.zoom.us/v2`, and points to a neighbouring file, `authentication.md`, for authentication details.

The surface that the reference covers is small. It counts 4 endpoint operations on 4 path templates, a path template being a URL path that may contain a placeholder such as `{sessionId}`. All four operations are GET requests, and all are grouped under a single tag, Sessions.

The reference also states its own purpose. It is for endpoint discovery and inventory. The skill's `examples/` directory has a different job, which is to show orchestration patterns, and the reference warns against treating those examples as the canonical source of path names.